**I went looking for an effort setting on the thinking config in Rust and came up empty. Where does it live?**

Effort belongs to the output config. In the Anthropic Rust SDK (in beta), thinking and effort are set through two separate methods on the `MessageCreateParams` builder. Adaptive thinking is turned on with `.thinking(ThinkingConfigAdaptive::new())`. The effort level is placed on an `OutputConfig`, which is then passed to `.output_config()`. This request to Claude Opus 5.6 uses both, with effort set to `EffortLevel::High`:

```rust
let params = MessageCreateParams::builder()
    .model(Model::ClaudeOpus5_6)
    .max_tokens(1024)
    .messages([MessageParam::user("Plan a three-stop bike route.")])
    .thinking(ThinkingConfigAdaptive::new())
    .output_config(OutputConfig::new().effort(EffortLevel::High))
    .build();
let message = client.messages().create(params).await?;
```